**The `AWS_REGION` shell leak into `make update-runtime-env`**

An `AWS_REGION` leak from the shell is what LEARNINGS.md in `anthropics/riv2025-long-horizon-coding-agent-demo` names as the root cause of agent sessions silently never starting. Running `make update-runtime-env` from a shell with `export AWS_REGION=<WRONG_REGION>` baked that value into the AgentCore runtime's environment. All secrets were in the target region, so Secrets Manager lookups broke and `get_github_token()` returned `None`. The handler immediately yielded an error and returned, leaving no GitHub comment, no SSM write and no CloudWatch logs, since OTEL never ran long enough to export.